"Is there a way to automate it?" was a question the Claude Code team also asked no matter what someone was trying to find out, according to Fiona Fung, Director of Engineering for Claude Code and Claude Cowork. At Code w/ Claude SF 2026 she gave her own example. Having Claude summarize customer feedback channels every morning went from a ritual she did manually with her coffee to something running automatically in the background.